Two modules of `commerce-common` in anthropics/commerce-agents have optional dependencies. `agent_sdk.py` needs `claude-agent-sdk` and `mcp_server.py` needs `mcp`, and the package installs them through the extras `[sdk]` and `[mcp]` respectively. Whatever the example hosts import arrives with a third extra, `[examples]`. Pinned versions of the test tools are kept in `requirements-dev.txt`.